Harvey's deployment of Claude had to satisfy stringent enterprise requirements, according to Anthropic's case study on the legal AI company. The case study lists three. The deployment needed to meet security and privacy standards, it needed to follow strict compliance protocols, and it involved rolling out significant capacity across multiple regions in accordance with local data processing requirements.